Ticket title in a catering company's tracker: "Assistant history gets modified, fix it." The event-quoting assistant runs on Claude Fable 5.1, and four engineers have added to its request code over time. A single request now carries a regenerated system prompt, a reworded opening message and a stripped reminder, and nobody knows how to scope the ticket.

On models with preserved thinking, such as Claude Fable 5.1, the Claude API checks each replayed `thinking` block against the system prompt, tools and messages before it, and any edit invalidates the blocks after it. Several edits hitting the same request is the usual case in a harness that grew gradually. The unit of work is then the attribution line: one edit with one site in the code, as printed by the `prefix_diff.py` script. The overall break pattern is too coarse. This ticket splits into three, ranked and fixed separately.